An interface that shows a Claude Managed Agents reply as it is written does not have to wait for the finished `agent.message` event. The session stream can send a preview of the text first, in `event_start` and `event_delta` events. This capability is called event deltas, and a client must ask for it by passing the query parameter `event_deltas[]` when it opens the stream:

```
GET /v1/sessions/{session_id}/events/stream
```